`deploymentMode` is a Claude Desktop setting for third-party (3P) deployments, added in v4.16336.0 (2026-11-03). It takes three values: `3p` runs the app only on the organization's third-party setup, `1p` runs it only signed in to Claude.ai, and `any` lets each person choose. It is not read from a bootstrap server. With `3p`, the provider or `bootstrapUrl` must be in the same profile, or Claude.ai's sign-in opens. Older versions read only `disableDeploymentModeChooser`, which Setup no longer offers, so for `3p` set that key to `true` too.